**Is it safe to run concurrent workers that change who can use a plugin?**

Serialize them per plugin. In the Plugins API for Claude Enterprise, installation settings control who can use an organization-owned plugin, either for the whole organization or for one group:

```
POST /v1/organizations/plugins/{plugin_id}/installation_settings/{target}
DELETE /v1/organizations/plugins/{plugin_id}/installation_settings/{target}
```

Send writes for the same `plugin_id` one at a time. When several arrive together, some can be answered with `503` and `x-should-retry: true`. Those requests are safe to send again after a second or two. This behavior is separate from the rate limits, so it can occur while you are well under the organization's 60 writes per minute.